**What does the Claude Code npm package actually install?**

*I assumed `@anthropic-ai/claude-code` was a plain JavaScript CLI, but I see a package named `@anthropic-ai/claude-code-darwin-arm64` next to it. What is that?*

That is the native Claude Code binary for your platform. The `@anthropic-ai/claude-code` npm package pulls the binary in as a per-platform optional dependency, and `@anthropic-ai/claude-code-darwin-arm64` is one of those.

Two things have to happen for a working install. First, the platform package is downloaded. Second, the postinstall step of `@anthropic-ai/claude-code`, a script that runs after installation, swaps the binary in. Until then, `claude` is only a placeholder script. Skip either the download or the postinstall step and the placeholder remains where the binary should be.